A blank chat bubble shows up in a marathon-coaching app right after the backend asks Claude to condense the training history. The display code takes every Claude API response, looks for reply text, finds none, and renders an empty message.

This is the expected result of on-demand compaction, the beta feature enabled with the `compact-2026-09-04` header and `"compaction": {"type": "summarize"}`. Its response holds exactly one content block, of type `compaction`. No reply comes with it, and no thinking either. The response also identifies itself through its stop reason:

```json
"stop_reason": "compaction"
```

The fix is to check `stop_reason` before rendering. When the value is `"compaction"`, the app skips the bubble and stores the block unchanged in the history, where it replaces the messages that were summarized.